A freight company extracts shipment details from emails using structured outputs, the Claude API feature that shapes a reply to a JSON schema. Shortly after a move from Claude Opus 5.5 to Claude Opus 5.6, its log shows an occasional response ending for a reason the code has never seen.

That value is `schema_enforcement_failed`. With structured outputs or strict tool use (tools marked `strict: true`), Claude Opus 5.6 can give this stop reason in the rare case where a response fails to match the schema. Claude Opus 5.5, earlier Opus models, Claude Sonnet 5.5, and Claude Sonnet 5 don't return it, so code written for them may have no branch for it.

The developer should upgrade to the latest version of the SDK and update the response-reading code to recognize the value. A deployment on Amazon Bedrock sees the mismatch differently, because Bedrock returns an error instead of this stop reason.